Priya, a junior engineer at a logistics company, is setting up a fresh project for an app that will run inside the Zoom client. The sample projects she has looked at depend on different releases of the same library, and she has to pick one.

For new Zoom Apps projects, the zoom-apps-sdk skill in the partner-built Zoom plugin for Claude (repository anthropics/knowledge-work-plugins) recommends `@zoom/appssdk` version `^0.16.26`. That package is the Zoom Apps SDK, the JavaScript API for web apps in Zoom's embedded browser.

The recommendation matches the version used by `zoomapps-sample-js`, the official Zoom sample that the skill calls the simplest and most up-to-date (last updated Dec 2025). Other official samples use earlier versions, such as 0.16.0, ^0.16.7 and ^0.16.8. Priya sets her dependency to `^0.16.26` and imports the package:

```javascript
import zoomSdk from '@zoom/appssdk';
```